A platform team lead named Tomasz is deciding whether one add-on for Claude could cover the spread of work his four engineers do on Ankra: setting up clusters one day, fixing pipelines the next, chasing outages after that.

The Ankra plugin for Claude covers that range in two ways. First, it adds agent skills, each focused on an area of the work. The areas are clusters, stacks and Helm addons, GitOps, CI/CD, secrets, observability, security and troubleshooting. Second, it adds slash commands, which are named actions that begin with a slash, to stand up a cluster, ship a service and triage a failure.

Tomasz can match those three jobs to specific commands: `/ankra-new-cluster` stands up a cluster, `/ankra-ship-service` ships the code in a repository, and `/ankra-triage` investigates a failure and proposes the fix.